A mock-interview coach plays a skeptical hiring manager through very long practice sessions. Every so often, its backend started Claude's next reply with a note restating the persona and the candidate's résumé highlights.

Refreshing context this way is called context hydration, and the note was a prefill: a partial assistant message on the last turn. Claude 4.6 and later models and Claude Mythos Preview return a 400 error for that. For very long conversations on the Claude API, the same reminder goes into the user turn:

```text
Reminder: you are the hiring manager. The candidate has five years in logistics.
```

If the coach becomes a more complex agentic system, two other routes are worth considering. One is hydrating through tools: exposing a tool that contains the context, or encouraging its use, based on a heuristic such as the number of turns. The other is supplying the context during context compaction.